Anyone wanting to see Claude Security, Anthropic's code-scanning product, run from start to finish can watch a full walkthrough: the first scan, a validated finding, and then a targeted patch worked through in Claude Code. After the demo, the team that built the product holds an open Q&A for deployment, integration, and roadmap questions. Anthropic offers this on demand as the webinar "Claude Security: Putting Claude to Work for Defenders".